Suppose a task needs a different URL policy, another approval callback or an extra member switched on. The way to apply such a change in the Anthropic TypeScript SDK is to construct a fresh instance of your `BetaAbstractBrowserToolset20260801` subclass with the new value. A fresh runner from `client.beta.messages.toolRunner` is needed as well. This rule covers every option of the beta browser toolset, `browser_toolset_20260801`.